**I figured the Transcription & Subtitles plugin just hands you a subtitle file, and getting the captions onto the picture itself is up to you. Is that right?**

No, it goes one step further than that. The Claude marketplace listing for Transcription & Subtitles says that the plugin can also save a copy of the video with the subtitles drawn in, meaning that the words appear in the video image. That copy is saved back to your MegaScenes library, the same library that the original file came from. This subtitled copy is an additional capability alongside the plugin's main output, which is text and timestamped SRT subtitles made from the speech in an audio or video file in your MegaScenes library.